Permanent removal is the second of two events at the end of a Sealed Safety Data object's life in a Google Cloud Storage bucket used with Enterprise Frontier Safeguards (EFS), a beta feature. The first event is deletion, which the bucket's own lifecycle rules perform after the object is 28 days old. Permanent removal follows at least a day after that. Sealed Safety Data holds prompts, responses, and model reasoning, encrypted in Anthropic's format.